**When a Claude Code background session won't open because its host process quit**

Background sessions in Claude Code run inside a background service. Sometimes that service starts and then exits before it is ready to take connections, which leaves Claude Code unable to open the session you asked for. Provided the service wrote an error on its way out, Claude Code quotes the first line it wrote, plus the exit code or signal, so you can see the cause. The report takes this form:

```text
Couldn't reach the background service (background service exited before it became reachable (exit code N): <the service's first error line>) — run 'claude daemon status'
```